**`disable-model-invocation` and the refusal Claude receives**

`disable-model-invocation` marks a Claude Code skill so that an attempt by Claude to invoke it is refused. Claude Code 2.1.222 (August 4, 2026) improved that refusal. It was changed to tell Claude to ask the user to run the skill instead of replicating the skill's workflow.